**A 40 MB body: fine for upload, too large for validation**

A 40 MB request body is within the 200 MB size limit for uploading a plugin but over the 32 MB limit for marketplace validation, where the Plugins API for Claude Enterprise answers `413`. A request of acceptable size can still collide with existing state. If the name is in use, another upload that conflicts is under way, or the version's `content_scan` still reads `processing`, the status is `409`.